Idle, and not waiting on you: that combination ends the tailing of a Claude Managed Agents session in PHP. Idleness shows up as an event of type `session.status_idle`. Whether the session expects something from your code is in `$event->stopReason->type`, where `requires_action` means it does and streaming should go on. Combined, they form this exit condition inside `foreach ($stream as $event)`:

```php
if ($event->type === 'session.status_idle' && $event->stopReason->type !== 'requires_action') {
    break;
}
```

Once the loop has ended, the code calls `$stream->close()` on the stream opened with the Claude PHP SDK's `streamStream()` method.